**Q: I'm not a designer, and I've heard Anthropic has something where you just type what you want and get a finished design back. Is that real, and would the result look like my company or like a generic template?**

The tool you're thinking of is Claude Design. You describe what you want in plain language, and the tool produces the design from that description. Anthropic's description of its Code with Claude session "Designing with Claude: from prompt to production" says the outputs are production-quality. The same description calls Claude Design a tool that "ships in your brand," meaning the work is meant to come out in your own brand. Both points, the production quality and the brand match, are Anthropic's claims about the product.